# Decision Guide: Should launch-watcher Surface This Ticket?

The launch-watcher agent in Anthropic's claude-for-legal Product Counsel Plugin is instructed to run a lightweight version of the plugin's `is-this-a-problem` triage on the title and description of each upcoming launch ticket. The questions below cover its calibration check and its privacy triggers. A yes to any of them puts the ticket on the filtered list that is posted to the channel.

**Does it match the calibration table?** This table records the company's own risk patterns. A match with "usually requires work" or "usually blocks" is enough.

**Does it mention data handling?** The keywords are "new data", "collect", "tracking", "personal data", "PII" (personally identifiable information) and "user data".

**Does it mention health?** "Health", "medical" and "HIPAA", the US health information law, are triggers.

**Does it mention young users, and which group?** "Under 13", "children" or "COPPA", the US children's online privacy law, points to a children's privacy review. "Teen", "minor", "13-17", "age-appropriate" or "student" points to a teen / age-appropriate-design review. The agent file keeps the two apart, describing the second as a different regime with different calibration.

**Does it change legal text?** Changes to "terms", "policy" or "agreement" are flagged.

**Does it name a vendor or a country?** A third-party vendor is flagged when it is not on the approved list. A country name is flagged as a sign of jurisdictional expansion.

**Is it moving from "beta" to "GA"?** The transition to general availability is flagged because commitments change.

A ticket that clears all of these questions can still be surfaced through the agent's separate list of AI governance keywords. One that matches neither a calibration pattern nor any keyword is not listed for review.